# Timeline: One Pull Request Under Agent Approval Check

This example follows a pull request in a repository that uses Agent Approval Check, the GitHub Action in anthropics/claude-code-action that demands human approval for AI-agent commits. Two approvals are required, and both the author and the reviewer have write access.

**The PR opens.** The action scans the commits, author and reviews for configured agent identities: a committer email, a bot login, or a bot's `APPROVED` review. One commit carries the committer email `noreply@anthropic.com`, so the gate applies. Had nothing matched, the action would have posted `success: No agent activity` and stopped.

**The author vouches.** GitHub's UI doesn't let authors approve their own PR, so the author comments `/approve <sha>`, giving the current head commit as 12–40 hex characters. The collaborators permission API confirms write access, and the count becomes one. An author never counts for more than one approval, and a fork-PR author lacking write access on the base repository could not count at all.

**The agent pushes again.** The head SHA moves, the action re-evaluates, and the author's earlier `/approve` comment is flagged stale because its SHA no longer matches.

**A bot approves.** `claude[bot]` submits an approving review. It adds nothing, since agent and excluded-bot logins never count.

**A colleague approves.** The reviewer submits a normal GitHub Approve review. It counts toward the threshold, but a review does not start a run by itself, so the status stays `pending` for now.

**The author approves the new head.** A fresh `/approve` comment with the new SHA triggers a run. The action counts the latest `APPROVED` review per login plus the matching comment, finds two distinct humans with write access, and posts `success`.